Nonprofit leaders who want to find funders that support causes like theirs can do that research inside Claude. The Claude marketplace lists a plugin for this job, presented as a way to build funder research into a user's AI workflow. Its name is Kindora Funder Discovery, and its marketplace page carries an "Add to Claude" link.